**When rustup finds no toolchain in the Windows sandbox**

Rustup's shims cannot locate a toolchain inside the sandbox unless they are told where the rustup directory is. That directory is the user's configured one, or `%USERPROFILE%\.rustup` by default; cargo's is likewise the configured one or `%USERPROFILE%\.cargo`. A directory is offered only when it exists and lies within reach of the profile read grant, so a location outside the profile yields nothing, not even the default. These directory values are `RUSTUP_HOME` and `CARGO_HOME`, returned by `windowsProfileReadEnv` in the Windows alpha of the Anthropic Sandbox Runtime (srt).